A podcast-transcription startup names its S3 buckets like domain names, and its developer plans `claude.data.podcasts` for the bucket that will hold Anthropic's retained data.

The Enterprise Frontier Safeguards (EFS) CloudFormation template rejects that name. Its `BucketName` parameter, the name of the bucket the stack creates in the startup's account, accepts lower-case letters, digits and hyphens, and no dots. The pattern it enforces is:

```text
^[a-z0-9][a-z0-9-]{1,61}[a-z0-9]$
```

A name such as `claude-data-podcasts` fits. The value also has to match what is already on record. When the file came from the Claude Console, `BucketName` is the name entered there. When another company registers the bucket on the startup's behalf, it is the name the startup gave that company.